**Code review flagged my substring check on a Managed Agents error message. Overcautious?**

*Two jobs sometimes update the same agent. I search the error's `message` for a phrase to spot the collision, and it has worked fine so far.*

The reviewer has it right. The text of `message` can change, so a conflict should never be detected from it. Test the HTTP status instead: on Claude Managed Agents endpoints (beta), a conflict is status 409.

A 409 carries the error type `conflict_error` and means the request conflicts with the resource's current state. Updating an agent with a stale `version` is one example, and it matches your two-job situation. Replace the substring search with a comparison of the response status to 409, and use `message` only as descriptive text in your logs.